**What a `fallback_message` entry does and doesn't prove**

`fallback_message` is an entry type in `usage.iterations`, the per-attempt usage list of a Claude Messages API response under server-side fallback (beta). Its presence establishes one thing: a fallback model ran. That model may have declined as well, in which case the app receives the last refusal. The outcome is read from `stop_reason`. Any value other than `refusal`, such as `end_turn`, means that the fallback model answered.